Where is the dead link, what is wrong with it, and what should be done about it? Claude answers these three questions for each dead link, and it groups the links by their cause, when it works with one plugin from the Claude marketplace. That description comes from the marketplace listing for the plugin, which is called Broken Link Checker.